**Our RTMS webhook handler does its setup work and then returns 200. We keep getting duplicate connections. Related?**

Very likely. The Zoom Plugin's zoom-rtms skill says a webhook handler for Zoom Realtime Media Streams (RTMS) must send its 200 response immediately, before any processing at all. When the response is delayed, Zoom retries the webhook, and those retries produce duplicate connections. Your handler has the order reversed: acknowledge with 200 first, and only afterwards do the setup work. The skill puts this first on its list of the most common RTMS problems, and its troubleshooting guide covers it under webhook response timing in `troubleshooting/common-issues.md`.